# Runbook: rotating SAML certificates and SCIM tokens in Claude for Government

Two pieces of a Claude for Government identity setup get rotated, and a tenant administrator handles each by hand on the Identity and access page: the identity provider's SAML signing certificate, and the SCIM secret token, which is the bearer token the provider presents when it pushes users and groups.

## SAML signing certificate

Claude for Government knows only the federation metadata that an administrator pasted in. It never retrieves the metadata from a URL, so it doesn't pick up a new certificate from the provider by itself. When the provider rotates its signing certificate:

1. Download the new metadata XML from the provider.
2. Paste the full document into the **IdP metadata XML** field.
3. Click **Update**.

The signing requirement stays the same: the provider has to sign the SAML assertion, not only the response.

## SCIM secret token

More than one SCIM token can be active at once, and that overlap allows rotation without an outage. Keep this order:

1. Generate a new token.
2. Update the identity provider to use it.
3. Confirm that a sync succeeds.
4. Revoke the old token.

Revocation comes last because it takes effect immediately.

The new token's full value appears only once, right after you create it, so copy it into the identity provider before clicking Done. From then on the token table displays a short hint, the last few characters of each token. If you lose the value, generate another token and revoke the one you lost.